Marta runs finance at a small architecture studio and already works with Claude most days. She wonders whether she can ask about company card spending in the same place. Her studio uses Pliant, a corporate card and spend management platform, and Pliant has a listing in the Claude marketplace for this purpose. The listing says users can query and manage their Pliant corporate spend, cards, team and accounting directly in Claude. Both verbs matter: Marta can look things up and also make changes. The condition is that everything happens within her existing Pliant permissions, so she reaches the same data in Claude that her Pliant role already permits. To start, she opens the Pliant page at claude.com/marketplace/plugins/pliant and selects "Add to Claude".